# Worked Example: Triaging History Edits in a Claude Fable 5.1 Coding Agent

A team runs a coding agent on the Claude Messages API with Claude Fable 5.1. That model has preserved thinking: a `thinking` block is valid only while the system prompt, tools and earlier messages match those that produced it.

**Finding edits.** The team adds `anthropic-beta: thinking-binding-controls-2026-08-01` to production requests and leaves `block_binding` unset. Sent alone, this beta header neither enables enforcement nor alters the model's input. Requests that finish without an error list each failing block as `thinking_mismatch_allowed` under `input_transformations`.

**Recording them.** Request diffs and code reading confirm three edits. For each, the team notes the `pattern` (the cause as the API words it) along with these details:

| Edit | Code site | Traffic class | Kind |
|---|---|---|---|
| Timestamp in system prompt | Prompt builder | All sessions | Accidental |
| Plugin landing inline on request 2 | Tool declaration | Plugin sessions | Accidental |
| Compaction the product relies on | History manager | Long sessions | Deliberate |

**Assigning remedies.** Both accidental edits are removed outright. The compaction serves the product, so it is slated for replacement by an append-only form, one that leaves sent content untouched. A deliberate edit with no such form yet would be measured first and then decided on.

**Measuring cost.** Header-only data locates failures but cannot show what enforcement costs, because the failing blocks still reached the model. The per-request opt-in is the field `prefix_mismatch_behavior`, so the team keeps the header and adds the following to a test slice:

```json
{"thinking": {"type": "adaptive", "block_binding": {"prefix_mismatch_behavior": "drop_block"}}}
```